During code review, Ravi suggests tidying a colleague's weather server: create the server object once at the top of the file and have the setup function hand back that same object every time. It looks cheaper, so why construct it repeatedly?

With the TypeScript SDK for the Model Context Protocol (MCP), the factory given to `serveStdio` should return a new `McpServer` on every call. `serveStdio`, which serves over standard input and output, calls the factory whenever it needs an instance. One of those calls is for a `server/discover` probe, and that instance is discarded if the client falls back to the 2025-era `initialize` handshake.

```typescript
function buildServer(): McpServer {
  const server = new McpServer({
    name: "weather",
    version: "1.0.0",
  });
  // register tools here
  return server;
}
```

Ravi withdraws the suggestion and leaves `new McpServer` inside `buildServer()`.